A product manager for a book-club app wants members to see two buttons, agree and refuse, when a discussion begins recording, and she asks what refusing actually does. When Zoom Video SDK cloud recording starts, participants may need to consent. The choice is made through an `IZoomVideoSDKRecordingConsentHandler`, a consent object passed to the delegate callback `onCloudRecordingStatus`. The Zoom plugin's Windows guide shows both options side by side:

```cpp
void onCloudRecordingStatus(RecordingStatus status,
                            IZoomVideoSDKRecordingConsentHandler* handler) override {
    if (handler) {
        // Options:
        handler->accept();   // Accept recording
        handler->decline();  // Decline (will leave session)
    }
}
```

The two calls are alternatives. `handler->accept()` accepts the recording, while `handler->decline()` declines it and causes the user to leave the session. A member who presses refuse therefore exits the discussion. The plugin's `RecordingManager` example accepts automatically, with a comment that in production you may want to prompt the user.